Two consultants are scoping a Zoom integration for a property management firm. One has already chosen the authorization method because he used it on a previous job. His colleague asks who will actually be granting access to whom, and neither of them can say yet.

The `/setup-zoom-oauth` skill in the partner-built Zoom plugin (in Anthropic's knowledge-work-plugins repository) lists this among its common mistakes: "Picking a grant before clarifying the actor and tenant model." An OAuth grant is the flow through which an app gets authorized. The skill's workflow puts the steps in the opposite order from the consultant's. Step one is to determine the app model and who is authorizing whom, and step two is to choose the correct grant flow. The consultants should therefore answer the colleague's question first and pick the grant afterwards.